"Deprecated" is the status that Claude Opus 4.5 holds on the Claude API, and it has two parts. First, the model is still functional. Second, it is no longer recommended. The recommended replacement is Claude Opus 5.6, which is the current Opus model. A migration guide covers what changes in the move from Claude Opus 4.5 to Claude Opus 5.6.